**Q: I normally expose GKE services with a `gce` Ingress. Fine to do the same for Claude apps gateway?**

No. An external GKE Ingress of class `gce` provisions a public forwarding-rule address, and the `/login` private-network check rejects that address. On GKE, put Claude apps gateway behind an internal Ingress of class `gce-internal` instead.

If you run the gateway on Cloud Run, the equivalent is an internal Application Load Balancer placed in front of the service. On either track the HTTPS front end is yours to provide. The Google Cloud example configures the gateway to sit behind that internal Application Load Balancer, but its steps don't create the load balancer, so plan to build it separately.